`thinking: {type: "adaptive"}` turns on adaptive thinking in the Claude API, which leaves it to Claude to determine when to think and how much.

```text
thinking: {type: "adaptive"}
```

The supported models are Claude 4.6 and later models and Claude Mythos Preview. Agentic work is the recommended use, including multistep tool use, complex coding, and long-horizon agent loops. Thinking is especially helpful for complex multistep reasoning and for reflecting on results after tool use.